With a browser tab of security advice on one screen and his agent's configuration on the other, a developer is comparing settings line by line. The agent books rehearsal rooms for a music school and runs on Claude Managed Agents (beta), Anthropic's hosted surface for stateful agents.

The `claude-api` skill bundled with Claude Code automates the comparison. Its `managed-agents-secure` subcommand checks an agent's settings against the guide "Secure your Managed Agents deployment":

```text
/claude-api managed-agents-secure
```

He can type the agent's ID after the subcommand. If he leaves it off, the skill asks for it. The check is read-only and changes nothing, so the booking agent's settings remain as they were until he edits them himself. He needs a current Claude Code version and the `ant` CLI set up for the agent's workspace.